**Q: So I'm building a little bot on the Zoom Video SDK for Linux, and I'd love to grab people's video frames and dump them to disk. What do I write, and when do I hook it up?**

Write a class that implements `IZoomVideoSDKRawDataPipeDelegate` and override `onRawDataFrameReceived(YUVRawDataI420* data)`, which is where you save or process each frame. Hook it up inside `onUserJoin` or `onUserVideoStatusChanged` by subscribing it to the user's video pipe at a resolution such as `ZoomVideoSDKResolution_720P`. This is the raw video capture pattern from the Zoom plugin's Video SDK guide:

```cpp
class VideoCapture : public IZoomVideoSDKRawDataPipeDelegate {
    void onRawDataFrameReceived(YUVRawDataI420* data) override {
        // Save to file or process
    }
};

IZoomVideoSDKUser* user = /* from callback */;
IZoomVideoSDKRawDataPipe* pipe = user->GetVideoPipe();
pipe->subscribe(ZoomVideoSDKResolution_720P, new VideoCapture());
```